**We launched Cowork this morning and I keep refreshing the claude.ai analytics page. Why isn't today's activity there? I assumed it was live.**

The admin dashboard, which is the claude.ai org analytics view, refreshes daily. Yesterday's data is available today, so this morning's launch will show up tomorrow. Once it does, you'll see Claude Cowork alongside Chat and Claude Code, covering everything from active users to Cowork sessions. Members who have the unified Claude experience appear under "Chat and Cowork unified" instead of Chat or Cowork. For real-time visibility, use an OTEL endpoint, which exports event-level Cowork session telemetry to your SIEM or observability platform.